"We have no Pydantic models, and we need to know when Claude is done." Neither concern calls for a hand-written loop on the Claude API. Raw JSON Schema is valid input to Python's `@beta_tool` and, with no Zod involved, to TypeScript's `betaTool()`; the remaining SDKs define tools with ordinary structs, maps or classes. As for completion, whichever message comes out last before iteration stops is the answer. Both properties belong to the beta SDK tool runner.